**My MCP tunnel returns `502 No route configured for host`, and mcp-proxy logs `no route for host`. I suspect `tunnel_domain` in my config is off. Is that the likely culprit?**

It is. In the Docker Compose setup from the mcp-tunnels plugin's `/create-docker-mcp-tunnel` command, this pair of messages means `tunnel_domain` in the proxy config is missing or wrong. mcp-proxy, Anthropic's proxy container, strips that domain from the incoming hostname to find the subdomain it looks up in `routes`.

Set `tunnel_domain` to the exact domain shown on the tunnel detail page in the Claude Console, which looks like `abcd1234.tunnel.anthropic.com`. After editing the file you must restart the proxy, because it does not reload its config on its own:

```bash
docker compose restart mcp-proxy
```